Moving streaming logic into its own file is the day's chore for a developer on a film-festival programme writer. The C# code that displays Claude's synopses live worked in the old file, but the top few lines stayed behind, and the editor now underlines type names in the new one.

Streaming with an aggregator in the Claude API C# SDK, where a `MessageContentAggregator` collects events so that the final `Message` is available after the loop, starts from three using directives:

```csharp
using Anthropic;
using Anthropic.Helpers;
using Anthropic.Models.Messages;
```

With those at the top of the file, the streaming code follows, using an existing `client` and a `MessageCreateParams` object called `parameters`:

```csharp
var aggregator = new MessageContentAggregator();
await foreach (RawMessageStreamEvent streamEvent in client.Messages.CreateStreaming(parameters).CollectAsync(aggregator))
{
    // show the synopsis as it arrives
}
Message message = aggregator.Message();
```